# Drill: pick the right identifier for Claude Platform on AWS

Four strings on Claude Platform on AWS contain `aws-external-anthropic`, and they are not interchangeable. Match each situation to one string.

- A: `aws-external-anthropic`
- B: `aws-external-anthropic.{region}.api.aws`
- C: `com.amazonaws.{region}.aws-external-anthropic`
- D: `aws-external-anthropic.amazonaws.com`

**Situations**

1. You are completing cURL's `--aws-sigv4` value.
2. You are writing the policy of an AWS KMS key to use as a customer-managed encryption key (CMEK).
3. You are creating an interface VPC endpoint for AWS PrivateLink.
4. You are typing the host in a request URL.

**Answers**

1. **A**, the SigV4 service name. The full value is `aws:amz:<region>:aws-external-anthropic`. If the signing credentials are temporary (an IAM role, SSO or STS), add the `x-amz-security-token` header. Omit it for long-term IAM user credentials. SDK clients handle this header automatically according to where the credentials come from.
2. **D**, the service principal to which the key policy must grant access. A wrong choice here stays hidden at registration. It appears when the key is attached to a workspace, because the attach call's encrypt/decrypt round is the implicit validation and no separate validation step exists.
3. **C**, the endpoint service name, such as `com.amazonaws.us-east-2.aws-external-anthropic`.
4. **B**, the base URL's hostname, which is also the service's private DNS name.

As a memory aid, B and C contain a region, while A and D do not.